Priya manages a company's Claude rollout, and her director has asked which chat projects people actually worked in last Tuesday. She wants the answer broken down project by project and pulled by a script.

The Claude API's beta organization analytics has an endpoint for this, called Get Chat Project Usage:

```
GET /v1/organizations/analytics/apps/chat/projects
```

It fits her question because it returns per-project activity for a given day. One day is the unit it reports on, so Priya asks about Tuesday and gets that day's activity for each project.

The endpoint uses cursor-based pagination, meaning that results are divided into pages and a cursor marks the position from which the next page continues. Priya's script therefore sends the `GET` request and follows the cursor from page to page until it has collected all of the day's project activity.